A real estate agent keeps two kinds of jottings: remarks about a person, such as a buyer, and remarks about a particular exchange with that person. Before adding the Allo plugin to Claude, she wants to know whether it handles both.

Allo, the sales communication plugin on the Claude marketplace, lists separate tools for each kind. For contact notes it names two:

```
allo_create_contact_note
allo_delete_contact_note
```

For conversation notes it names three:

```
allo_create_conversation_note
allo_get_conversation_note
allo_delete_conversation_note
```

Both kinds have a create tool and a delete tool, and the conversation notes also have a tool with `get` in its name. The agent can add Allo from claude.com/marketplace/plugins/allo with the "Add to Claude" button.